Last week a customer of an agricultural-forecasting app had a visible standing in Anthropic's safeguards program. This week, after the developer opted her Python client into an extra beta, the same lookup shows nothing.

The value she reads is `programs.efs`, the customer's Enterprise Frontier Safeguards (EFS) status on their user profile in Claude Platform. When a status is expected and the field is empty, the first diagnostic step is to read it again under cleaner conditions: retrieve the individual user profile without any beta whose name starts with `user-profiles-`. Some of those betas leave out `programs` (`Programs` in C# and Go), so the status can be absent from the response because of the request itself.

She should remove every such beta from the call and fetch that one profile. If the status is still empty, the next step is to look for the customer's eligibility mark.